Stream-first ordering is the safe way to work with session events in Claude Managed Agents (beta). A session event stream carries real-time updates from the agent, but only those emitted after the stream was opened. If a `user.message` goes out while no stream is connected, the agent's earliest events may be emitted before the client starts listening, and that stream will never deliver them. This is a race condition. Open the stream, and send events only once it is open.